# Troubleshooting failed checks in anthropic-sdk-python

These answers follow the CLAUDE.md of the Anthropic Python SDK repository.

**The suite passes under Pydantic v2 but fails in another pass.** `./scripts/test` covers the oldest and newest supported Python under Pydantic v2, then repeats under Pydantic v1 on the oldest only, as v1 doesn't support the newest. The newest also gets the MCP tests against `mcp>=2`. Setting `UV_PYTHON` narrows the run to one version. Pydantic v1 support is required: read fields with `anthropic._compat.get_model_fields`, and send other v1/v2 differences through `_compat.py` or `_models.py`.

**A warning failed the run.** That is expected under `filterwarnings = error`.

**A snapshot needs refreshing.** Because the suite uses xdist, run the command below, adding `--http-record` for HTTP snapshots.

```sh
./scripts/test --inline-snapshot=fix -n0
```

**Ruff reports `T201` or `TID251`.** The first bans `print` outside `tests/`, `examples/`, `scripts/` and `bin/`. The second bans `functools.lru_cache`; use `lru_cache` from `_utils`.

**A suppression looks tempting.** A `# noqa`, `# pyright: ignore` or `# type: ignore` usually signals faulty code. Repair the code or its types first, and suppress only when the checker is wrong. Ruff's `select` list is short, and a `noqa` for an unselected rule does nothing.

**A breaking-change check failed in CI.** If it was `scripts/detect-breaking-changes.py`, a public symbol was removed since the base. The other check, `scripts/detect-breaking-changes`, runs `./scripts/lint` with the base's `tests/api_resources`, `tests/test_client.py` and `tests/test_response.py` to see whether they still type-check. The base is the `breaking-change-baseline` tag when present, otherwise `main`, and the job skips when neither exists. Neither check detects a changed signature in a hand-written helper, which the contributor must report.